**Q: Is it allowed to pair Claude Sonnet 5.6 with another copy of itself as the advisor? And is Claude Sonnet 5.5 close enough to work too?**

Itself, yes; Claude Sonnet 5.5, no. With the advisor tool, which is in beta, Claude Sonnet 5.6 accepts only these advisors:

- Claude Sonnet 5.6
- Claude Opus 5.6, 5.5 or 5
- Claude Fable 5.2, 5.1 or 5
- Claude Mythos 5.2, 5.1 or 5

Naming anything else, including Claude Sonnet 5.5 or Claude Opus 4.8, makes the request fail with a 400 error, so replace such an advisor when you migrate.

Whichever advisor you choose, the advice is returned encrypted in an `advisor_redacted_result` block. Your application code can't read its contents.